# Worked example: from an Idira SWA node group to a Claude federation rule

A team runs a pod in the namespace `my-namespace` under the Kubernetes service account `my-service-account`. Their Idira Secure Workload Access (SWA) trust domain is `prod.example.com`, and the node group is `k8s-nodegroup`. They want this workload alone to reach the Claude API through Workload Identity Federation.

The first task is the SPIFFE ID, the identity that SWA assigns. Node groups build it from a template, and the defaults are:

- Kubernetes: `spiffe://<trust-domain>/<node-group>/ns/<namespace>/sa/<service-account>`
- Unix hosts: `spiffe://<trust-domain>/<node-group>/workload/<identifier>`

The team uses the file-based setup, in which spiffe-helper fetches the JWT-SVID (the token carrying the SPIFFE ID). SWA identifies spiffe-helper itself, so the template takes the values of the place where the helper runs. As a sidecar in the pod, that means the pod's namespace and Kubernetes service account.

The complete ID goes into `subject_prefix`, and `audience` is `https://api.anthropic.com`:

```json
{
  "name": "swa-prod-my-service-account",
  "issuer_id": "fdis_...",
  "match": {
    "subject_prefix": "spiffe://prod.example.com/k8s-nodegroup/ns/my-namespace/sa/my-service-account",
    "audience": "https://api.anthropic.com"
  },
  "target": {
    "type": "service_account",
    "service_account_id": "svac_..."
  },
  "workspace_id": "wrkspc_...",
  "oauth_scope": "workspace:developer",
  "token_lifetime_seconds": 600
}
```

Two different service accounts are involved. The Kubernetes one is part of the SPIFFE ID, while `svac_...` is the Anthropic service account that the workload acts as.

The rule is one of three required resources, with a federation issuer and that Anthropic service account. To create them, the team visits `platform.claude.com/keys/workload-identity` in the Claude Console and follows **Connect workload**, **New provider**, **Custom OIDC**. The wizard ends by showing a test snippet with the IDs. Sending identical values to the Admin API is the other route.